An MCP server could present an agent token at an authorization server's token endpoint as though it were a workload authorization grant, the short-lived JWT (beta) that a self-hosted Claude Managed Agents server exchanges for an OAuth access token. To avoid opening that route, leave every token endpoint out of the `agent_identity.direct.audiences` setting.